# Timeline: One Participant's Session with the Zoom Video SDK for Web

This illustrative sequence follows one participant's app through a session, using methods listed in the Zoom Video SDK for Web API reference of the partner-built Zoom plugin (anthropics/knowledge-work-plugins).

**After joining.** The app calls `getMediaStream()` on its `VideoClient`. This returns `Stream`, the object for media operations, and the call belongs after the join.

**Checking video capability.** The app reads four booleans: `isSupportHDVideo()`, `isSupportMultipleVideos()`, `isSupportVirtualBackground()` and `isCapturingVideo()`. It also asks `getVideoMaxQuality()` for the highest `VideoQuality` and `getMaxRenderableVideos()` for the number of videos that can be rendered.

**Choosing audio devices.** `getMicList()` and `getSpeakerList()` supply `MediaDevice[]` lists. `getActiveMicrophone()` and `getActiveSpeaker()` give the current device IDs as strings. When the participant picks other hardware, the app calls `switchMicrophone(micId)` or `switchSpeaker(speakerId)`.

**Trying a background.** `previewVirtualBackground(canvas, image)` shows a preview and `stopPreviewVirtualBackground()` ends it. The app then applies the choice:

```typescript
stream.updateVirtualBackgroundImage('https://example.com/image.jpg');
const status = stream.getVirtualbackgroundStatus();
```

The status method has a lowercase "b" in "background" and returns a `VirtualBackgroundStatus`. Passing `'blur'` would blur the background instead of using an image.

**Preparing a screen share.** The app fills in a `ScreenShareOption`, whose three fields are optional booleans. `secondaryAudio` shares with audio, `optimizedForVideo` optimizes for video, and `requestReadReceipt` requests a read receipt.

**Clearing the background.** `updateVirtualBackgroundImage(undefined)` removes the virtual background.